**A link that filled in the repository for one person only**

Mei shared a link with two contributors to her project. For one of them, Claude's phone app opened with the right codebase already chosen. For the other, it wasn't selected.

The link used the optional `repo` parameter of `claude://code/new`, which opens the new-session composer for Claude Code in the Claude mobile apps for iOS and Android. The parameter pre-selects a GitHub repository written in owner/name format, with the slash URL-encoded as `%2F`:

```
claude://code/new?repo=anthropics%2Fclaude-code
```

Capitalization is not the culprit, because the value is case-insensitive. The condition to check is the GitHub connection: `repo` is ignored if the repository isn't in the user's connected GitHub account. Mei should ask the second contributor whether that account includes her project. Both contributors also need Claude Code access for the link to work.